**25 tools for application security posture**

Twenty-five is the number of tools that one Claude marketplace listing gives for exploring and analyzing an organization's application security posture, which it describes as covering services, endpoints, vulnerabilities, findings, dependencies and third-party integrations. The figure comes from the listing's own description of the extension. That extension is Miggo, the MCP (Model Context Protocol) server for Miggo's public API.